Client ID Metadata Documents in Model Context Protocol (MCP) proposal SEP-991 (created 2025-07-07) are files that an OAuth client hosts at the HTTPS URL it uses as its identifier. Each one MUST be valid JSON and include at minimum four fields:

- `client_id`, matching the document URL exactly
- `client_name`, a human-readable name for authorization prompts
- `redirect_uris`, an array of allowed redirect URIs
- `token_endpoint_auth_method`, set to "none" for public clients

SEP-991 records the design as accepted and has Final status; the current MCP specification is authoritative.